Pulling team bios, deal tombstones or existing library slides into a PowerPoint deck depends on the organization's content library being configured first, and that configuration is an admin's job inside auxi. Once an admin has done it, Claude can insert those items into the presentation the user has open, using the auxi plugin from the Claude marketplace.